**The `tool_result`-only rule in programmatic tool calling (Claude API)**

Programmatic tool calling lets Claude's code, running in the code execution tool (`code_execution_20260120` or later), call a developer's tools. While such calls are pending, the user message that answers them must consist solely of `tool_result` blocks, which carry tool output back to the running code. A `text` block makes the message invalid, even when it follows the results. A valid reply looks like this:

```json
{
  "role": "user",
  "content": [
    {
      "type": "tool_result",
      "tool_use_id": "toolu_01",
      "content": "[{\"customer_id\": \"C1\", \"revenue\": 45000}]"
    }
  ]
}
```

The rule does not cover regular client-side tool calls, where text may come after tool results.